For behavior that should apply to all of a client's HTTP traffic, the Anthropic PHP SDK lets you supply either a callable or an object. A callable receives the request and a `$next` closure that carries the request onward. An object implements `Anthropic\Middleware` and its method `handle(RequestInterface $request, \Closure $next): ResponseInterface`, using the `Psr\Http\Message` interfaces. Both forms are registered through the `middleware` request option. This callable only forwards:

```php
$forward = function (RequestInterface $request, \Closure $next): ResponseInterface {
    return $next($request);
};

$client = new Client(requestOptions: ['middleware' => [$forward]]);
```